# Recipe: filter and join Security posture records in Python

A job that compares Claude Compliance API Security posture results with stored Activity Feed activities must remove what cannot be compared, then line up fields whose names differ.

```python
KNOWN = {"attested", "changed", "renewed", "cleared", "lapsed"}
SKIP = {"descriptive", "not_applicable", "not_evaluated"}
ALIAS = {"mdm_cowork_required_organization": "mdm_chat_required_organization"}
PAIRS = {
    "completed": {"attested_completed"},
    "accepted_risk": {"attested_accepted_risk", "failed_check_accepted_risk"},
    "control_failed": set(),
}

def select(response, stored):
    ids = {c["id"] for c in response["controls"]}
    usable, unknown, absent = [], set(), set()
    for a in stored:
        if a["organization_uuid"] != response["organization_id"]:
            continue
        if a["action"] not in KNOWN:
            unknown.add(a["action"])
            continue
        control = ALIAS.get(a["control"], a["control"])
        if control in ids:
            usable.append((control, a))
        else:
            absent.add(control)
    entries = [c for c in response["controls"] if c["status"] not in SKIP]
    return usable, entries, unknown, absent
```

**Organization.** The response's `organization_id` equals the activity's `organization_uuid`. The activity also has an `organization_id`, but that one carries the `org_` prefix.

**Control.** `controls[].id` equals `control`, apart from the alias shown.

**Time.** Where the response shows the attestation, `attestation.attested_at` is the `created_at` of the newest `attested`, `changed`, or `renewed` activity. Parse both and compare them as times, since string comparison is the wrong test.

**Status.** `PAIRS` maps an activity `status` to the response statuses that correspond to it while the attestation is in effect. Its `control_failed` entry is empty because no response status pairs with it.

**Leftovers.** Activities in `unknown` stay out of the whole check, and each new `action` value is flagged for review once. Controls in `absent` are reported as not in the response, never as Passed (`passed`). A run on which an entry is `not_evaluated` does not count for that control.